**Editing pass: corrections to a draft security summary of a Claude Enterprise MCP tunnel**

*Draft:* "The tunnel secures Claude end to end."
*Revision:* An MCP tunnel protects traffic between Anthropic and the tunnel stack in our network. Three layers protect a request: outbound TLS from the tunnel client, authenticated with a connect token; a TLS session that encrypts from Anthropic to our proxy through the tunnel; and OAuth sign-in on every MCP server.

*Draft:* "Anthropic's content delivery network (CDN) can never obtain tunnel requests."
*Revision:* The TLS session defeats a CDN that only forwards or logs the Anthropic-to-proxy hop. A compromised CDN can take both tokens (connect and setup) in transit, or take an Owner's claude.ai session, then add its own certificate authority and receive our requests.

*Draft:* "An Owner's login is harmless without the tunnel tokens."
*Revision:* Owners, including the Primary Owner, can create both tokens, so the session needs nothing else to impersonate our proxy. A possibly exposed Owner account triggers the compromise response, as do both tokens or a private key. One kind of token alone triggers the leak response.

*Draft:* "Each route serves only the team that requested it."
*Revision:* Claude may call any route for any member. Member limits are enforced by restricting access on the MCP server.

*Draft:* "A route publishes only the MCP path."
*Revision:* All paths on the route's internal host and port are exposed, and each should require authentication. OAuth metadata, token and registration endpoints can remain open on that port. Other endpoints that must work unauthenticated, such as health, metrics or an MCP server without sign-in, belong on a port that has no route.